The folder a program is launched from and the folder its script lives in are not always the same, which matters when ES module (ESM) TypeScript code reads a local image for the Claude API. A file located relative to the current working directory needs just a bare relative path, as in `fs.readFileSync("./sample.png")`. A file located relative to the script needs the script's own directory, and ESM code derives it from `import.meta.url`: `const here = path.dirname(fileURLToPath(import.meta.url))`.